Design concepts that would ordinarily need weeks of development can be shown to a customer in real time, in the middle of an interview. Feedback and iteration then happen on the spot, while the conversation with the potential user is still under way. Anthropic's case study on Zapier attributes this to the way Zapier's Design teams prototype with Claude artifacts.